A plugin for a Java-based music notation program suggests chord progressions with Claude. The plugin runs inside the host application, does not control how that process is launched, and receives the API key as a plain string from the host's plugin configuration.

Manual configuration in the Anthropic Java SDK suits this case, because it does not depend on system properties or environment variables. It takes three calls: start with `AnthropicOkHttpClient.builder()`, hand the key to `.apiKey(...)`, and finish with `.build()`.

```java
import com.anthropic.client.AnthropicClient;
import com.anthropic.client.okhttp.AnthropicOkHttpClient;

AnthropicClient client = AnthropicOkHttpClient.builder()
    .apiKey("my-anthropic-api-key")
    .build();
```

In the plugin, the string from the host takes the place of `"my-anthropic-api-key"`. The result is an `AnthropicClient` ready for `client.messages().create(params)`. Build it once and reuse it, since each client holds a connection pool and thread pools that work more efficiently when requests share them.